To give a Claude Code plugin file system access through a local Model Context Protocol (MCP) server, a configuration can run `npx` with three arguments: `-y`, the package name, and a path for which `/allowed/path` stands in as a placeholder.

```json
{
  "filesystem": {
    "command": "npx",
    "args": ["-y", "@modelcontextprotocol/server-filesystem", "/allowed/path"],
    "env": {
      "LOG_LEVEL": "debug"
    }
  }
}
```

Its `env` block gives `LOG_LEVEL` the value `debug`. This use of `@modelcontextprotocol/server-filesystem` is how the plugin-dev mcp-integration skill illustrates the stdio server type.